**Before extending a working tag report**

A one-month cost report by tag runs fine, and now someone wants a different period or a second dimension such as `claude_project_id`. Either edit calls for a check beforehand, because the Usage and Cost Analytics API places limits on grouping by `tags.claude_apps`. Planning should also cover the considerations for a report by project tag, which hold equally for reports with chat and session tags, a beta offering for eligible Claude Enterprise organizations.